A student working through an agent tutorial runs the test script and sees nothing finish for over a minute. She starts to wonder whether her laptop has frozen.

A wait of that length is expected in the Ship Your First Managed Agent workshop from Anthropic's anthropics/cwc-workshops repository. Each check and each question put to the agent takes one to three minutes. The reason is that `check.py` runs the real agent against the live API. The dashboard's Metrics, Logs and Deploys pages come from mock data, but the agent on Claude Managed Agents is live.

She can plan on that pause for every check and for every question she asks the agent, such as "What caused the checkout latency spike?"